**Why a developer's own gateway URL stops taking effect**

After an administrator delivers settings to a machine, whether by managed settings file, macOS plist, Windows HKLM policy, or policy helper, a developer may find that the Claude apps gateway address they configured personally is no longer used. Claude Code does this by design: administrator settings turn off a gateway named at the user level. The affected keys are `forceLoginMethod` and `forceLoginGatewayUrl` in the user settings file `~/.claude/settings.json`, an option available from Claude Code v2.1.295.